At a walk-in session in Sacramento, a student hears four stories: a cyclist's injury, a broken signed lease-to-own deal, a handshake agreement gone bad, and a scam found out last spring. She drafts a last day to sue for each and wants a rough check.

Anthropic's legal-clinic plugin (Claude for Law School Clinics) lists these approximate California statutes of limitations in its plausibility bands:

- Personal injury: about 2 years from injury (CCP § 335.1, with discovery rule complications).
- Written contract: about 4 years from breach (CCP § 337).
- Oral contract: about 2 years from breach (CCP § 339).
- Fraud: about 3 years from discovery (CCP § 338(d)).

The starting event differs by row, so she needs the right trigger date for each client. The figures are plausibility windows rather than holdings, and the citations stand as `[model knowledge — verify]` unless her supervisor has replaced them.